**Internal wiki table: one row or three for `temperature`, `top_p`, `top_k`?**

*I'm documenting Claude API parameter status for my team. Do they differ in any way I need to record?*

One row is enough, because Anthropic's list of API parameter deprecations treats the three identically:

- **Status:** removed in API version `2026-10-21`.
- **Behavior:** a 400 error under that version. Earlier API versions return the 400 when the parameter is set to a non-default value on Claude 4.7 and later models or on Claude Mythos Preview.
- **Recommended replacement:** omit the parameter and use prompting to guide model behavior.

Record the status as "removed" for `2026-10-21`, so nobody on your team reads the row as a soft warning. None of the three has its own exception or its own substitute.